Who issues the credential for managing Claude Enterprise spend limits, and who decides what it may do? The organization's primary owner handles both, working in claude.ai. An integration that sends `POST` or `DELETE` requests to the Spend Limits API needs the owner to select `write:spend_limits`, while one that sends `GET` requests needs `read:spend_limits`. The credential that results is an Enterprise Admin API key, which all of the API's endpoints require.